`prompt` is an optional query parameter of `vscode://anthropic.claude-code/open`, the URL that opens a Claude Code tab in VS Code. Its value is text to pre-fill in the prompt box, and it must be URL-encoded. The text is filled in but not submitted automatically. This URL opens a tab with "review my changes" in the prompt box:

```text
vscode://anthropic.claude-code/open?prompt=review%20my%20changes
```